**Default attack surface reduction**

Default attack surface reduction is the first of the three stages in the attack surface analysis of the Claude Security plugin for Claude Code. It looks for code that the default configuration reaches but that default functionality never uses. The stage has two outputs: patch files that close that code off, and a regression suite with which to test those patches.